**Getting a link to the run you just started**

Noor builds internal tools for a support team. Her bug-escalation button starts a cloud Claude Code run, but colleagues then ask her where they can see what it is doing.

The answer is already in the response she has been discarding. When a POST to the `/fire` endpoint of a Claude Code cloud scheduled task (formerly a routine, in research preview) succeeds, it returns JSON identifying the new session:

```json
{
  "type": "routine_fire",
  "claude_code_session_id": "session_01HJKLMNOPQRSTUVWXYZ",
  "claude_code_session_url": "https://claude.ai/code/session_01HJKLMNOPQRSTUVWXYZ"
}
```

Noor can read `claude_code_session_url` and record it with the escalation. Opening that URL in a browser shows the run in real time, and from there she can review the changes or continue the conversation manually. The endpoint ships under the `experimental-cc-routine-2026-04-01` beta header, so this response shape may change during the preview.